Dana runs a tutoring site where each student has a separate ongoing conversation with a coding agent. She needs some handle to store next to each student's account so that tomorrow's question lands in the right conversation.

The handle is the session ID in the Claude Agent SDK. A session is the conversation history the SDK saves to disk, and both resuming it and forking it (copying its history into a new session) require that ID. Dana reads it from the `session_id` field on the result message, whose type is `ResultMessage` in Python and `SDKResultMessage` in TypeScript. Every result carries the field, whether the run succeeded or ended in an error.

```python
if isinstance(message, ResultMessage):
    session_id = message.session_id
```

The value looks like `5b3f2c1a-8d4e-4f6b-9a7c-2e1d0f9b8a6c`. A connection or process failure yields no result message, so this check captures nothing in that case.